**Q: New to skill testing here. Do I need to write all my pass/fail checks before I run the first eval on my Agent Skill?**

No, write them afterward. In Agent Skill evals these checks are called assertions: verifiable statements about what the output should contain or achieve, such as "Both axes are labeled" for a skill that draws charts. Add them once you have seen the first round of outputs, because you often don't know what "good" looks like until the skill has actually run.

For the first pass, each test case only needs a realistic prompt, a human-readable description of the expected output, and any input files. Run those, look at what comes back, and then turn what you learned into assertions.